**I'd like to see how many tokens each team member burns in Claude Desktop. What gets reported to Anthropic for that, and can I undo it?**

That is usage analytics in the Enterprise Admin Console: session, token, and estimated-cost counts per user, conversation, and model. To collect it, turn on **Report desktop usage to this organization** on the **Telemetry & updates** page. The switch is off by default, and the counts carry no prompt, response, or file content.

Users' apps report new counts only while the switch is on. Turning it off stops new reports but doesn't delete counts Anthropic already received. An administrator can delete the stored counts, and Anthropic keeps a record of that deletion request.